The fields `OfWebSearchTool20260318`, `OfBashTool20250124`, `OfTextEditor20250728` and `OfCodeExecutionTool20260120` on `anthropic.ToolUnionParam` declare four Anthropic-defined tools in the Anthropic Go SDK: web search, bash, text editor and code execution. Each field takes a pointer to its matching `Param` struct, which can be left empty. The entries go in the request's `Tools:` slice.

```go
Tools: []anthropic.ToolUnionParam{
    {OfWebSearchTool20260318: &anthropic.WebSearchTool20260318Param{}},
    {OfBashTool20250124: &anthropic.ToolBash20250124Param{}},
    {OfTextEditor20250728: &anthropic.ToolTextEditor20250728Param{}},
    {OfCodeExecutionTool20260120: &anthropic.CodeExecutionTool20260120Param{}},
},
```